**Archive a Memory Store (Claude API beta)**

Archive a Memory Store is the Claude API beta operation for archiving a memory store, the resource that holds memories. It is a POST request to the store's path plus `/archive`:

```
POST /anthropic/v1/memory_stores/{memory_store_id}/archive
```

The beta reference lists it separately from Delete a Memory Store, which uses the DELETE method and has no suffix:

```
DELETE /anthropic/v1/memory_stores/{memory_store_id}
```